Claude can take on three kinds of work for university researchers, according to Anthropic's higher education page. It can work through literature spanning hundreds of papers. It can refine a methodology section. It can also interpret a dataset. Researchers are one of the groups, alongside faculty and administrators, that Anthropic addresses in describing Claude for higher education, its university-wide plan for institutions.